**Schema steps for strict tools and structured outputs in a Claude Sonnet 5.6 migration**

Strict tools and structured outputs both rely on a schema, and either feature adds two tasks to a move to Claude Sonnet 5.6. The Messages API code needs a path for output that fails the schema, and the schemas need their nonstandard keywords removed. Both tasks apply from every starting model: Claude Sonnet 5.5, 5, 4.6, 4.5, and 4, plus Claude Haiku 5.5 and 4.5.